Some applications on the Claude API will meet situations that their developers never anticipated while building them, and some tasks need more input from the user before they can be finished. Handling new situations and asking the user for further input are both benefits of one architecture, in which Claude receives a set of basic tools and plans how to use them. That architecture is called an agent.